Two to three pages go to the Proposed Investment Strategy, the longest part of a six-part client proposal, and one to two pages go to Expected Outcomes, which follows it. About Our Firm and Understanding Your Needs come first at one page each, while Fee Structure and Getting Started close the document, also at one page each. Anthropic sets this order and these lengths in the investment-proposal skill of its anthropics/financial-services repository.